n × R, the number of eval cases times the number of reps (repeat runs) per case, sets the noise in an eval of a Claude API application. For a pass rate, the noise floor (half-width of the paired-difference 95% confidence interval) is roughly `1/sqrt(n·R)`, so raising either factor lowers it. Cases and reps are therefore two knobs on one dial. Decide both at the moment the case set is sized, as a single budget, and do not leave reps as an afterthought.